**Questions from an Enterprise owner about Claude in Chrome**

*Is our plan covered, and which models work?*
Yes. Claude in Chrome, the extension that lets Claude act on websites in Google Chrome, is available on Enterprise along with the other paid plans: Pro, Max, Ultra, and Team. It runs on all public Claude models.

*What do I have to turn on?*
For the extension's side panel to run as a Claude Cowork session, enable both Claude in Chrome and Cowork in the cloud. Until you do, members get the classic side panel. On Max, Ultra, and Team plans the panel is already a Cowork session, and Pro users receive it as the rollout reaches them.

*What happens to conversations after that?*
Each side panel session appears in the member's history like any other Cowork session. It belongs to the Claude account rather than the machine, so it can be continued on the web, in Claude Desktop, or on Claude Mobile.

*Members will ask about the required permissions. What are these ones for?*

| Permission | Purpose |
|---|---|
| `sidePanel` | Shows Claude beside the page |
| `storage` | Keeps preferences across browser restarts |
| `unlimitedStorage` | Stores local data beyond Chrome's normal extension limits |
| `alarms` | Runs scheduled tasks at chosen times |
| `notifications` | Alerts the user when a task ends or needs action |
| `offscreen` | Plays notification sounds in the background |
| `downloads` | Downloads and opens files from websites when asked |
| `declarativeNetRequestWithHostAccess` | Identifies the extension to Anthropic's servers, for understanding usage and troubleshooting |
| `nativeMessaging` | Will integrate with Claude Desktop or Claude Code once Anthropic enables that capability |

The extension requires other permissions too, including those for controlling pages and tabs.